On charts, the `pptx-author` skill in Anthropic's financial-services repository states a preference with a condition attached. When fidelity matters, Claude is told to prefer embedding a PNG rendered from the model over using native pptx charts. The skill applies to headless managed-agent sessions, in which the PowerPoint deck is written to disk as a file and no live document is edited.